Stamp collectors upload album pages, and an app has Claude point out each stamp. The developer would like to warn a user immediately if a page would be shrunk, without waiting for a full model answer.

Claude's Token counting endpoint can do this test. It honors the `transformations` field, so an embedded base64 image marked as below is rejected exactly as the Messages API would reject it when resizing is required, before any inference runs:

```json
{
  "type": "image",
  "source": { "type": "base64", "media_type": "image/png", "data": "..." },
  "transformations": { "oversized_image": "error" }
}
```

Two cautions apply. Counting rejects images supplied by URL or file ID rather than fetching them, so the page must be embedded. Also, the count is an estimate made from the image's dimensions without full processing. An album page can count successfully and still be refused by the Messages API for exceeding its request limits.